**I ran `ant auth login` and my Python code using the Anthropic SDK works with no key at all, which was a nice surprise. But an older script of mine still fails. Doesn't logging in set `ANTHROPIC_API_KEY` for me?**

It doesn't. The `ant` CLI's login stores an OAuth profile on disk, and later `ant` commands and Claude API SDK calls find that profile by themselves. That's why a client built with no arguments works after login:

```python
client = Anthropic()
```

A script that reads `ANTHROPIC_API_KEY` directly from the environment never consults the profile, so logging in does nothing for it. Either change that script to construct a bare `Anthropic()` client and let the SDK locate the credentials, or supply it with an actual API key.